**Choosing which sandbox violations Claude Code leaves unreported**

Out of the box, Claude Code reports all sandbox violations. To drop some of those reports, you map a piece of the command text to an array of strings found in the violation, typically filesystem paths. Writing `*` in place of the command text applies the entry to all commands. The access itself stays blocked. User, project, local, and managed settings files all accept the mapping, although project and local settings are subject to limits. It belongs under `sandbox.ignoreViolations`:

```json
{"sandbox": {"ignoreViolations": {"*": ["/etc/hosts"]}}}
```